**How to put questions to Claude with the Origin plugin**

The Origin plugin for Claude lets users ask about AI agent activity on their endpoints in plain English. According to the plugin's listing in the Claude marketplace, Origin Analytics connects Claude to live endpoint telemetry through a typed analytics graph covering endpoints, identities, sessions, prompts, and files. The steps below turn that description into a way of asking.

1. **Start with the agents.** Ask Claude which AI agents are running across the fleet, for example, "Which agents are running on our endpoints?"
2. **Move to the people.** Ask who is using those agents. Identities are one of the five kinds of data in the graph.
3. **Look at the instructions.** Ask which prompts are being issued. Prompts are also part of the graph.
4. **Check the files.** Ask what files the agents are touching, since the graph spans files too.
5. **Tie the questions to a purpose.** The listing names four uses: investigating suspicious sessions, auditing AI usage for compliance, hunting shadow AI (AI tools in use without an organization's approval), and building adoption reports.

A team preparing an adoption report might spend most of its time on the first two steps, because that report concerns which agents run and who uses them. An investigation of a suspicious session would more likely draw on the prompts issued and the files touched.